A podcast app lets listeners ask questions about an episode and jump to the speaker turn that answers them. The developer first sent each transcript as one long text file, but the references pointed at single sentences and did not line up with who was talking.

The citations feature of the Claude Messages API, which returns the source passages behind each claim, accepts three document types. Plain text and PDF documents are both split into sentences automatically. Custom content documents hand that choice to the developer, which makes them the type to pick for lists, transcripts, special formatting or more granular citations.

For the podcast, the developer builds a `document` block whose `source` has `"type": "content"`, puts each speaker turn in its own text block, and sets `"citations": {"enabled": true}`. A speaker turn then becomes the smallest piece Claude can cite.